**I'm guessing I have to remove the # from channel names before passing them to the Slack plugin's channel-digest command. Right?**

No, you can leave it on. The channel-digest command of the partner-built Slack plugin in anthropics/knowledge-work-plugins takes a comma-separated list of channel names as its argument, which the command file refers to as `$ARGUMENTS`. Its first step tells Claude to parse that argument into individual channel names and to strip the leading `#` and whitespace from each one. So an argument like this:

```
#channel-1, #channel-2
```

is meant to be read as the two names `channel-1` and `channel-2`. The commas are what separate one channel from the next.